From a basic request to an advanced agent implementation is the range a learner travels when studying Claude models on the AWS Bedrock API at Claude Academy. Along the way come API calls, tool use, retrieval augmented generation (RAG) pipelines, and Model Context Protocol (MCP) servers, plus automation with Claude Code and computer use. The course with this scope is "Claude with Amazon Bedrock".